Someone representing Anthropic's Claude for Legal project in a public space is covered by the same conduct rules as someone posting in the project's issues, pull requests or discussions. Every project space falls under those rules, including any other communication channel associated with the project. This reach is defined under the heading "Scope" in `CODE_OF_CONDUCT.md`, the Code of Conduct of the GitHub repository anthropics/claude-for-legal.